A backend lead named Tomasz distrusts automated review. If a model claims to have found a bug and then claims to have fixed it, he asks, who checks either claim?

The Claude Cookbooks recipe "Unblocking code review with the Claude Agent SDK" splits the work among three roles. One agent finds bugs in the pull request. A fresh agent then proves each bug with a failing test. A patcher fixes each proven bug, so its work is tied to bugs that passed the proof step.

The verdicts do not belong to any of those agents. In the recipe's words, "Code, not an agent, decides every proof and every fix." The agents hunt, write tests and write patches, while ordinary code rules on whether a test proves a bug and whether a patch stands. That division answers Tomasz's question about who does the checking.